**Keeping a diagnostic record next to the project**

Kwame is building his first Claude Code mod in a folder called `first-mod`. A teammate offered to help with a hook that seems to fail, and asked him for a record of what Claude Code did during the session. Kwame has only been copying bits of the conversation into chat.

What the teammate needs is the Claude Code debug log, which records each module loaded or refused, each failed hook, and each refused result. Two shell flags write one. `--debug` starts Claude Code with a debug log, and `--debug-file <path>` does so while letting you choose where the file goes. Kwame wants the file in his working folder, so he runs:

```bash
claude --debug-file ./mod-debug.log --plugin-dir ./first-mod
```

Here `--plugin-dir` points Claude Code at his working copy of the mod, and the log is written to `./mod-debug.log`.